To decide which customers need attention, an HVAC field-manual assistant sorts failed token refreshes by error code. After a colleague touched the back end's billing identity, the codes became a mix, and the developer needs to know what each one signals.

That identity is the operator service account of the app's Linked billing setup, the beta Claude API feature that charges customers' own Claude organizations. Once it is changed or archived, `auth.claude.com` answers refreshes this way:

| Token | After a change | After an archive |
| --- | --- | --- |
| Working | `unauthorized_client` | `unauthorized_client` |
| Already revoked or expired | `invalid_grant` | Either error |

Following a change, then, the two codes separate working tokens from dead ones. Following an archive they don't fully, because `unauthorized_client` can come back for a token that was already revoked or expired.